**Telling a coordinator which specialist gets which job**

Specialists become useful to a lead agent in Claude Managed Agents (beta) once it can reach them and knows what to send them. State the division of labor in the lead's system prompt, as in "You coordinate engineering work. Delegate code review to the reviewer agent and test writing to the test agent." Access is granted in the agent's definition: put the already created specialists in the `multiagent` block (type `multiagent_20261001`, unavailable on Amazon Bedrock) under `subagents.predefined_agents`. The example agent built this way is called "Engineering Lead".